**My no-gap MCP tunnel change failed, but the old project still runs. Can the bad config wait until Monday?**

*I tore down the second Docker Compose project for our Claude Enterprise tunnel after a check failed. The original looks fine, so I figured my broken edit in `config/` is harmless for now.*

Don't leave it. Both Compose projects run from one deployment directory, so the first project has no separate copy of those files. When it restarts, it reads the same files that you edited, including the mistake.

Removing the new project with `docker compose -p "${NEW:?}" down` (where `NEW` holds its name) is only part of the recovery. After a failed proxy, tunnel client or tool-call check, either revert the edit or fix it immediately.